Features marked "No" for legacy zero data retention (Legacy ZDR) on the Claude API are fundamentally stateful. The Batch API stores your jobs, the Files API stores your files, and code execution runs in persistent containers. Requests to these features are not blocked unless the feature eligibility table says otherwise. Choosing one steps outside the Legacy ZDR arrangement for that specific data, and the data is then retained under the feature's documented policy, such as 29-day retention for batch processing.